**Claude Console account and other starting requirements for Agent Skills**

A Claude Console account is one of three things needed to get started with Agent Skills, the feature that gives Claude specialized expertise for tasks like creating documents through the Claude API. New users sign up at platform.claude.com, and existing users sign in to the account they have. The second requirement is a way to send requests: a client SDK for your language, or `curl` together with `jq`. Basic familiarity with making API requests is the third.